First-launch setup that keeps coming back after each dev container rebuild, although a volume is mounted at `~/.claude`, points to a lost `~/.claude.json`. That file records that Claude Code setup was finished, and unless told otherwise Claude Code leaves it in the home directory, which does not survive a rebuild. The fix is in `devcontainer.json`: confirm that `containerEnv` assigns the volume's mount path to `CLAUDE_CONFIG_DIR`.